A custom IAM policy with five actions on one workspace ARN gives the minimal permissions for synchronous inference on a single Claude Platform on AWS workspace:

```json
{
  "Version": "2012-10-17",
  "Statement": [
    {
      "Effect": "Allow",
      "Action": [
        "aws-external-anthropic:CreateInference",
        "aws-external-anthropic:CountTokens",
        "aws-external-anthropic:GetModel",
        "aws-external-anthropic:ListModels",
        "aws-external-anthropic:GetWorkspace"
      ],
      "Resource": "arn:aws:aws-external-anthropic:us-west-2:123456789012:workspace/wrkspc_01AbCdEf23GhIj"
    }
  ]
}
```

It is written for AWS SigV4 authentication. When the principal authenticates with an API key instead, add a separate `Allow` statement for `aws-external-anthropic:CallWithBearerToken` with `Resource: "*"`.